`list_tools()` on a custom Python MCP client class retrieves all available tools from a Model Context Protocol (MCP) server. As written in the Claude Academy course "Introduction to Model Context Protocol", the method accesses the session (the MCP Python SDK's connection to the server), awaits the session's built-in `list_tools()` method, and returns the `tools` field of the result, typed as `list[types.Tool]`.

```python
async def list_tools(self) -> list[types.Tool]:
    result = await self.session().list_tools()
    return result.tools
```